A market-monitoring service lets each customer type in the sites their agent may visit. One customer entered a numeric server address, and creating the agent failed. The developer wants to highlight the bad row in the form.

Claude Managed Agents validates the `allowed_domains` and `blocked_domains` lists on `web_search` and `web_fetch`. A violation of the domain list rules returns a 400 `invalid_request_error` on agent create or update, and on session create or update when the request supplies `tools`. The message names the list and the zero-based index of the offending entry:

```
allowed_domains.0: IP addresses are not supported...
```

Here `0` points to the first item in `allowed_domains`, so the developer can map the index back to the customer's first row. Replacing the IP address with a plain hostname such as `example.com` resolves this particular error.